**Q: Somebody changed which model our team gets by default. What should I search for, and are there similar events for efficient mode or the router?**

Search the Compliance API's activity feed for `org_model_default_updated`, which records an administrator changing the default model setting for an organization or a role.

Two neighboring types cover unified Chat and Cowork. `org_model_low_agentic_mode_updated` is the efficient mode event, despite the different wording: an administrator turned efficient mode on or off for an organization or a role. `org_model_router_updated` records the same on or off change for the model router.

```http
GET /v1/compliance/activities?activity_types[]=org_model_default_updated&activity_types[]=org_model_low_agentic_mode_updated&activity_types[]=org_model_router_updated
```